**A curl command for listing federation issuers**

*Could someone give me a copy-paste curl for listing federation issuers in the Claude API? I've seen one with `$ANTHROPIC_API_KEY` in it, so I figure I put my Admin API key in that variable.*

Here is the command for the beta List Federation Issuers endpoint:

```bash
curl https://api.anthropic.com/v1/organizations/federation_issuers \
    -H 'anthropic-version: 2026-10-21' \
    -H "Authorization: Bearer $ANTHROPIC_API_KEY"
```

The variable name is misleading in this case. What follows `Bearer` has to be an OAuth access token with the `org:admin` scope, because this endpoint does not accept Admin API keys. Obtain the token with `ant auth login --scope org:admin` or through a workload identity federation rule, and make that token the variable's value before you run the command.